At a logistics company, dispatch planners lean on Claude throughout the day. One morning it stops working for all of them, and Devon, an Owner of the company's Claude Enterprise organization, needs something quicker than an ordinary help request. His first instinct is to hunt for a phone number.

Anthropic does not offer phone support. Help is given in writing through the support messenger and email. For a business-critical outage, though, organization owners and admins on qualifying Enterprise plans have prioritized options inside the messenger. The condition matters: the plan must be a qualifying Enterprise plan, and the person must be an owner or admin.

Devon logs in to Claude, clicks his name in the lower left corner, selects "Help," then "Get help," and looks for those prioritized options. If a live working session is needed, Enterprise customers can arrange one through their Anthropic account team.